Having set up a dedicated helper for checking code security, a platform engineer asks whether she must remember to summon it every time, and how to call it when she wants it on the spot.

Both routes exist for a custom subagent in Claude Code, which is a specialist defined once in a markdown file. According to Anthropic's guide, Claude delegates to it automatically whenever a task matches its description, with no prompting required. It can also be invoked by name, as in "Have the security-reviewer look at the staged changes." Since Claude uses the description field to decide when to delegate, the guide advises being specific about trigger conditions, not just capability: "Reviews code for security issues before commits" routes better than "security expert."